Financial institutions can deploy AI without compromising security or intellectual property, according to Anthropic's financial services guide to building autonomous AI agents. The guide gives two grounds for saying so in its discussion of Claude, Anthropic's family of AI models. One is a guarantee that the customer's data is never used to train the model, and the second is SOC 2 Type II certification.